**Annotated payload: what a failed memory lookup shows about Claude's memory tool**

The block below is an error result that an application sends back to Claude after a memory tool request for a missing file. The memory tool lets Claude keep files under `/memories` across conversations.

```json
{
  "type": "tool_result",
  "tool_use_id": "toolu_01C4D5E6F7G8H9I0J1K2L3M4",
  "content": "Error: The path /memories/notes.txt does not exist",
  "is_error": true
}
```

*Who produced it.* The application did. Claude only asks for file operations, and the application's handler runs them and reports the outcome in a `tool_result` block, setting `is_error` to `true` when the operation fails.

*Where `notes.txt` would live.* In storage that the developer operates. Memory storage is client-side, and the developer decides how long the data is kept. That arrangement is the detail attached to the tool's zero data retention status, which is eligible, with restrictions for the models designated as Covered Models.

*Which endpoint the exchange belongs to.* The memory tool is offered through the Messages API. For data handling, a single endpoint is named as applicable: `/v1/messages` with the `memory` tool. No second endpoint appears alongside it, so the tool's data handling status should be read as a statement about that combination.

*Which services can be on the other end.* The first-party Claude API is one of seven. The memory tool is also available through the Messages API, for all models, on these platforms:

- Amazon Bedrock
- Amazon Bedrock (bedrock-runtime)
- Claude Platform on AWS
- Claude Models on Google Cloud (Anthropic managed)
- Claude Models on Google Cloud (Google managed)
- Microsoft Foundry